Chloé set up Claude Desktop on her own computer at a small translation bureau and got the connection to the company's inference provider working. Her business partner needs the same setup, and her plan is to find the folder where the app keeps its settings and drag it onto a USB stick.

That shortcut is the one to avoid. The app's own saved configuration files should not be copied to another device, or to another user account.

The supported route is in Claude Desktop's configuration window, opened with **Developer → Configure Third-Party Inference…** once Developer Mode is enabled. Chloé selects the configuration in the picker at the top-right, clicks **Export**, and chooses a format. **Export** acts on the selected configuration and leaves her local settings untouched.